**Borrowing another SSH client on Windows for Claude Desktop**

An administrator who can't yet install Win32-OpenSSH can point Claude Desktop at an existing `ssh.exe` that sits next to an `ssh-keygen.exe`, as in Git for Windows. Three limits apply. Devices shared by several users are excluded. A path that is absent on a device makes SSH connections fail there. If `sshTransport` is `system-openssh`, the borrowed program carries the connection too, so it has to satisfy the Git for Windows client conditions. The setting that takes the absolute path is `sshClientPath`, and Claude Desktop must be quit and reopened afterward.